**Can my security server strip out the offending text and let the rest of the prompt through?**

No. Inference hooks, which route a Claude Enterprise organization's governed prompts through your AI security server before inference, accept two verdicts only: allow and deny. Rewriting a prompt isn't supported, and neither is redacting part of it.

An allow verdict looks like this and lets the request proceed:

```json
{"action": "allow"}
```

A deny rejects the request, which then never reaches the model. To help the user fix the prompt, put an explanation in the verdict's `deny_reason` field, which supplies the per-request reason in the blocked-by-policy message.